To keep stored conversations tidy, Amara wrote a cleanup step for her Vertex AI chatbot. It trims and rewords Claude's earlier reasoning before sending the history back on the next turn. Since she added it, follow-up turns have been failing a validation check.

Her chatbot uses extended thinking, in which Claude returns a thinking block with its reasoning ahead of the final text. Each thinking block includes a cryptographic signature, found under the `signature` key as a long token. The signature ensures that the thinking text has not been modified when the message is included in future conversation turns. If the thinking text is modified, signature validation fails, which is what her cleanup step triggers. Amara's fix is to exclude thinking blocks from the rewriting and pass them back exactly as Claude returned them, with text and signature intact.